**Q: How can I tell whether a live transcription message in my Windows Zoom Meeting SDK app is new text, an edit or a finished sentence?**

Look at its operation type, which uses the `SDKLiveTranscriptionOperationType` enum. As shown in the Zoom plugin's Windows Meeting SDK captions guide, it has six values. `None` is 0. `Add` marks new text added, `Update` marks text updated, `Delete` marks text deleted and `Complete` marks a complete sentence. The last value is `NotSupported`. The guide treats only `Complete` as final transcription text.

```cpp
enum SDKLiveTranscriptionOperationType {
    SDK_LiveTranscription_OperationType_None = 0,
    SDK_LiveTranscription_OperationType_Add,      // New text added
    SDK_LiveTranscription_OperationType_Update,   // Text updated
    SDK_LiveTranscription_OperationType_Delete,   // Text deleted
    SDK_LiveTranscription_OperationType_Complete, // Sentence complete
    SDK_LiveTranscription_OperationType_NotSupported
};
```